Before the first run on Claude Managed Agents (beta) can begin, a saved configuration has to be in place for that run to reference. This holds for every session, the platform's term for a run. A developer creates the configuration a single time and keeps its ID. From then on, each new run needs only the session call. The one-time step is `POST /v1/agents`, and the repeated step is `POST /v1/sessions`.